An ad storyboard, a packaging mockup, a product photoshoot, or a campaign key visual all count as marketing and paid-social creative, and in the Krea plugin for Claude that work goes to krea-marketing. The skill also covers packaging design, marketplace cards, product launches, and ads in static, UGC, and video form.